Whether an owner will let an automation run unattended depends on two pieces of information, in the view of Anthropic's Small Business plugin: the failure mode (how the task went wrong before) and the hard limit (what the skill must never do by itself). Without them the automation stays fragile. That is why "Capturing the Task", the reference file in the plugin's `build-agent` skill, puts the questions about the last bad run and about forbidden actions above its other suggested questions.